A new hire on a fintech's developer tools team inherits responsibility for what Claude can reach from Slack, and he wants an inventory of the packages of access that colleagues have put together. In Claude Tag these are Bundles, each with a name, description and instructions, and with Plugins, GitHub repositories, credentials and domains that are read through separate endpoints. Anthropic's beta Organization API lists them with List Bundles:

```
GET /v1/organizations/claude_tag/bundles
```

The response contains the organization's Bundles sorted by `created_at`, newest first, so recent additions are at the top. His inventory has one gap by design: a Bundle that Claude Tag manages for itself is left out of this list.